**A click and a bash command in the same conversation**

Claude calls `left_click` from the browser use toolset (`browser_toolset_20260801`) and also the bash tool, and your application builds both replies. They need different labeling. The click is a member call, so its `tool_result` carries `"toolset_name": "browser"` with that exact value. The bash call is not a member call, so its result carries no such field. Getting either one wrong, by omission, alteration, or addition, makes the Claude API return `invalid_request_error` over `toolset_name`.